# Troubleshooting: Console is still billed after Claude Code moved to Claude Enterprise

**Symptom.** Developers ran `/login` in Claude Code, picked the Claude Enterprise organization and saw no error, yet their usage keeps being charged to the old Claude Console organization.

**Cause.** A Console credential survived on the machine. An `ANTHROPIC_API_KEY` or `ANTHROPIC_AUTH_TOKEN` environment variable, or an `apiKeyHelper` setting, takes precedence over the new login and gives no warning that it is doing so.

**Fix on one machine.** Delete the two variables wherever they are defined, checking shell profiles, dotfiles and CI configs, and take out the `apiKeyHelper` setting. This cleanup belongs before the login. Credentials that pipelines still need should stay until automation has a working arrangement.

**Fix for the whole fleet.** IT should deploy the managed setting `forceLoginOrgUUID` with the UUID of the Enterprise organization. Managed settings are administrator-controlled Claude Code configuration that users and projects cannot override. Once this pin is in place, the failure becomes visible: Claude Code refuses to start and tells the user that the leftover `ANTHROPIC_API_KEY`, `ANTHROPIC_AUTH_TOKEN` or `apiKeyHelper` must be removed.

**If the pin misses first logins.** Check how it was delivered. Server-managed settings, which come from the admin console, reach a client only after its user has signed in, so they cannot stop a wrong first login. Ship the pin as an endpoint-managed file or an MDM policy. An organization that uses server-managed settings as well has to set `forceLoginOrgUUID` there too, because the two channels do not merge.